**Scanning agent-generated code for security vulnerabilities**

When an AI agent writes code, that output can be checked for security vulnerabilities. Among the plugins in the Claude marketplace on claude.com, one has this job as its stated purpose: its listing describes it as scanning agent-generated code for such vulnerabilities. That plugin is named Semgrep Guardian, and its marketplace page shows the "Anthropic verified" mark.